After migrating a crop-disease advice service to Claude Platform on AWS, an agritech developer spends twenty minutes in the Claude Console hunting for a way to name a new teammate a developer on the service's workspace.

That assignment isn't made on this platform. On Claude Platform on AWS, and equally on Claude Models on Google Cloud (Anthropic managed), nobody assigns workspace members or workspace roles, not even through the Claude Console. The cloud provider's identity and access management (IAM) controls who can call the API in a workspace.

For the AWS deployment, the teammate's access comes from an IAM policy that names the workspace's Amazon Resource Name (ARN). A Claude Console session there covers the whole organization, and some Console pages bypass IAM checks. Had the service run on Google Cloud, the developer would grant IAM roles on the Google Cloud project, where a role applies to every workspace in the project.